A new deployment directory is where a Docker Compose install goes when it replaces a compromised Claude Enterprise MCP tunnel whose banner said "This is a beta tunnel." The old directory is left behind because its `.env` can hold the old token or key. Whenever a directory isn't reused, also remove the old install's daily renewal, which is something that can still run. Handle the renewal before you delete the stored credentials.